**Fastest way to confirm SharedArrayBuffer is on for my Zoom Meeting SDK Web app?**

Open the browser console on the page and check two values. The SharedArrayBuffer guide in the partner-built Zoom plugin (anthropics/knowledge-work-plugins repository) uses `typeof SharedArrayBuffer === 'function'` to test whether the shared-memory API is available, and `window.crossOriginIsolated` to test whether the page is cross-origin isolated:

```javascript
// Check if SharedArrayBuffer is available
console.log('SharedArrayBuffer:', typeof SharedArrayBuffer === 'function');

// Check cross-origin isolation
console.log('Cross-Origin Isolated:', window.crossOriginIsolated);
```

The two checks are related, since SharedArrayBuffer requires cross-origin isolation. The first line reports on the API itself, and the second reports on the isolation state that your server headers or service worker are supposed to produce.